Every request from a sales-email drafting tool refreshes the pricing table inside the first user message. The team plans to run it on Claude Opus 5.5 and Claude Sonnet 5.5 and wonders whether rewriting history matters there.

It does. Both models run the same prefix check as Claude Fable 5.1: a replayed `thinking` block is valid only when the conversation before it is unchanged. Claude Opus 5.5 (observed 2026-09-23) and Claude Sonnet 5.5 (observed 2026-09-29) handled an edited history according to `prefix_mismatch_behavior`:

- `"error"` returned a 400.
- `"drop_block"` dropped the block as `prefix_binding_mismatch`.
- With the field unset, a `thinking_mismatch_allowed` entry was reported.

Sending new prices in a new message leaves the earlier conversation unchanged. Testing with `"error"` makes any remaining edit fail loudly. On Claude Sonnet 5.5, `drop_block` is unavailable with the thinking type `"between_tools"`.